Not every Claude API response marks the end of the work. In one case Claude needs a tool to be called, and the application is expected to run that tool and carry on. In another, seen in agentic flows, the model has paused and the turn can be picked up again. The response's `stop_reason` field, which gives the cause of stopping, distinguishes them: `"tool_use"` labels the request for a tool, and `"pause_turn"` labels the resumable pause.